**Q: What's the difference between inviting someone to a Claude artifact by email and just sending them the link?**

An email invitation is tied to one person. They sign in to Claude using the address you invited and get the access level you picked for them: Viewer, Commenter, or Editor. Nobody else can use that invitation. With "Anyone with the link," by contrast, access goes to whoever holds the link.

Choose an invitation when you want to name exactly who gets in and decide what each person can do. Email invitations for artifacts are in beta, and they're offered on Pro, Max, Ultra, Team, and Enterprise plans.